# Decision Guide: Which Carvana Pattern Fits a Team's Use of Claude Tag?

Anthropic's case study of the online car retailer Carvana describes several ways that teams put Claude Tag, an AI that works in Slack channels, to use. The retail science, customer verification, and wholesale platform teams share a starting point: their first alerts land in Slack, where Claude Tag watches the production monitoring channels and starts investigating automatically. Alex Devkar, Carvana's SVP of Engineering and Analytics, said teams go from alert to investigation, pull request, human review, and resolution. The setups differ from there.

**When the team wants consistent write-ups,** the retail science pattern applies. A standing prompt and a fixed root-cause format shape every analysis. One prompt was enough to teach the format, and Claude Tag had held to it since. The code's owner is identified and tagged, and engineers request the pull request in the same thread.

**When releases are the concern,** customer verification is the model. Each release is compared automatically with a baseline from the hour before it shipped, covering errors, warnings, and log volume. The logic is stored as a skill in the team's repo.

**When a team wants to test first,** the wholesale platform approach fits. That team ran Claude Tag for two weeks in its intake and alert channels with read-only access to what an on-call engineer would typically consult, including work tickets, build history, and code. The case study reports that across five cases it found the underlying cause and the relevant code.

**When an issue need not interrupt anyone in real time,** some Carvana teams schedule hourly checks, which catch failing pipelines and stale feature flags and start the fixes.